**Where delegated work runs and where its results go**

Work that a Claude Agent SDK main agent delegates does not run inside the main agent's own context. The subagent, a specialist with its own conversation history and tools, works separately. Once it has finished, what it found is handed back, and the main agent carries on from there. For example, the chief of staff agent in the Claude Cookbook's Python project resumes after receiving the financial-analyst's analysis of hiring five engineers. Both the separate execution and the return of results are handled by the Agent tool, enabled with `"Agent"` in `allowed_tools`.